An online furniture shop's support agent opens every refund conversation the same way: Claude reads the customer's message and immediately asks for the order it mentions. The developer sees that identical first tool call in every log, and the customer waits through it each time.

Prefetching removes that step in agents built on the Claude API. When code already knows which tool call the model will make first, it makes the call itself, outside the agent loop, and puts the result in the first user turn. The model skips one round trip. Here the developer's code pulls the order before the first request and includes it with the customer's message.

The technique is recommended for any lookup a task always does first. In the Claude Cookbook's November 2026 insurance desk agent, that meant `get_claim`, plus `get_estimate` page 1 for quotes. The cost is extra input tokens.